A graduate student has a folder of long review papers and wants an agent that can find, read and take notes on them. He is unsure how many abilities to give it for a first version.

The research agent in the Claude Cookbook on context engineering (March 20, 2026), written in Python for the Claude API, is a workable starting point with three base custom tools. `search_files` takes a `query`, searches filenames and contents for that keyword, and returns matching paths with a short excerpt. `read_file` takes a `path` and returns the full content of that document. `record_finding` takes a freeform `finding` and holds it for the current session only.

The agent loop, `run_research_session`, runs with or without any context-management configuration, since its `context_management` argument defaults to `None`. He can run it plain first and later add compaction (summarizing the window) or tool-result clearing, both of which need beta headers.